**Security review question: could someone other than Claude send `idp_hint=claude` to our connector's authorization endpoint?**

Yes, and trivially. Claude adds `idp_hint=claude` when a person clicks **Continue with Claude** while adding your connector (signing in with Claude is in beta), but anyone can type the same parameter into a URL. It asks you to sign the person in with Claude and skip your login form. It doesn't establish who the person is or which OAuth client sent the request. Your authorization server therefore shows its permission screen every time, with or without the parameter. The permission screen is the page where a person allows an OAuth client to access their account with you, and it is where they can see which client is asking, in case that client isn't Claude.